When Claude pauses to ask before it forwards a Gmail message or moves a Google Drive file to the trash, that pause is the default behavior outside Auto mode. The same request for explicit approval comes before sending or replying to mail and before sharing or moving files. Whether a member of a Team or Enterprise organization may let such actions proceed without a prompt every time is the owners' decision. This approval rule covers each action taken for the user through Claude's Google Workspace connectors.